A Claude API request that says nothing about thinking does not turn thinking off on Claude Opus 5 and later or Claude Sonnet 5 and later. For those models, omitting the `thinking` parameter entirely gives the mode called adaptive thinking. A Python SDK call to `claude-opus-5-6` therefore gets that mode whether it has no `thinking` argument or includes this one:

```python
thinking={"type": "adaptive"}
```